**Q: Our API tokens come out of a vault and expire quickly, so a fixed key won't work for me. Can Claude Code fetch a credential by running my script?**

Use the `apiKeyHelper` setting. It runs your own command to produce the credential that Claude Code sends with model requests, and it is meant for dynamic or rotating credentials such as short-lived tokens fetched from a vault.

```json
{
  "apiKeyHelper": "/bin/generate_temp_api_key.sh"
}
```

Claude Code runs the command through the system shell, which is `/bin/sh` on macOS and Linux and `cmd` on Windows. The command's output goes out in two headers, `X-Api-Key` and `Authorization: Bearer`, so have your script print the credential itself.